**Q: I'm not a lawyer. Will the /claim-chart skill still give me a chart?**

Yes, with a warning and a brief attached. When the Role under `## Who's using this` is Non-lawyer, the /claim-chart skill in the litigation-legal plugin (Anthropic's claude-for-legal repository) warns that the chart is a research draft, not a legal filing. It says that serving contentions, filing a brief or relying on the chart for a merits opinion has Rule 11 and substantive legal consequences, and that an attorney in the relevant jurisdiction must review it before any legal use. The chart is delivered alongside a one-page brief to bring to an attorney. That brief covers the claim or patent, side, jurisdiction, phase, elements, the supported/gap/needs-discovery counts, and the three most load-bearing open questions.